A nonprofit's grant-writing channel goes dormant each summer. Fatima wants Claude out of it until autumn, but she has held off because she fears losing everything it remembers, and she has started copying notes into a document as a backup.

With Claude Tag, the Claude app in Slack, three ways of stopping responses delete no data: asking Claude to stay quiet, removing it from the channel with `/remove @Claude`, and turning off the switch for a scope (a channel, workspace, or the organization). After removal, the channel's memory and routines stay on record, and re-adding Claude restores them.

One exception matters for a long break. If the organization has a retention period for sessions, the channel's sessions can still be deleted once they've been inactive for longer than that period. Fatima should find out whether her organization has one.